To estimate what automatic refusal retries will cost, look up the prices of the models on your fallback list, not only the model you first call. Every retry is a separate request billed at the rates of the model it's sent to, so two retries mean two more requests. The refused request may add to the bill too, since refusals are billed in some cases. This is how charges work for client-side fallback, the beta Messages API middleware in the Claude SDKs.